**Does the VillageSQL extension builder leave a paper trail, or only the finished code?**

It leaves a trail at every step. In the vsql-extension-builder skill, which belongs to the VillageSQL Skills plugin in the Claude marketplace, each phase of the 7-phase workflow produces tracked artifacts. The listing names four kinds: architecture docs, limitation logs, acceptance criteria and test output. Their stated purpose is that nothing gets lost between steps as an extension for VillageSQL (MySQL with extensions) moves from one phase to the next.